**When `claude update` doesn't clear the thinking error**

You ran `claude update`, restarted Claude Code, and still see `"thinking.type.enabled" is not supported for this model`. The error signals a version below the selected model's minimum, and an update doesn't always cross that line. Switching to the latest channel and updating again is the remedy when your install follows the stable release channel, where updates stop at the newest stable release even if a new model requires a higher version.